**Q: My lead wants a short justification for whichever Claude model we put behind a new feature. What should I be comparing?**

Weigh three things: capabilities, speed, and cost. For speed and cost, the current lineup compares as follows, with latency relative to the other models and base prices per million tokens:

| Model | Latency | Input / output |
| :-- | :-- | :-- |
| Claude Fable 5.2 | Moderate | $8 / $40 |
| Claude Opus 5.6 | Moderate | $4 / $20 |
| Claude Sonnet 5.6 | Fast | $2 / $10 |
| Claude Haiku 5.5 | Fastest | From $0.10 / $0.50 |

Actual latency depends on prompt length, output length, and thinking effort. On capabilities, Claude Opus 5.6 is built for long-running agentic coding and knowledge work and is the model to start with for most workloads. The Claude Platform guide "Choosing the right model" covers how to balance the three.